**What the Unity scene talks to in a Zoom Video SDK app**

A Unity scene and UI that use the Zoom Video SDK need a component to send calls to and receive updates from. One reference architecture gives both roles to a single script at its center: calls go from the scene into it, and updates come from it back to the scene. That script is the Session Manager Script. The design appears in the Video SDK Unity reference of the Zoom Plugin, the partner-built Claude plugin in anthropics/knowledge-work-plugins on GitHub that helps plan, build and debug Zoom integrations.